One tagging job that spans claude.ai projects in several linked organizations can't rely on a single credential. Sharing a parent organization doesn't let linked Claude organizations share a key for the beta project tag endpoints. A job of this kind sorts its project IDs by organization, and every linked organization supplies its own Admin API key.